**Archiving a vault credential**

Archiving a credential in a Claude Managed Agents (beta) vault purges its secret and frees its key for a replacement. It is the first step in changing an immutable field. For a different `mcp_server_url`, `secret_name`, `token_endpoint` or `client_id`, archive the existing credential and then create a new one with the desired values.